**`strictPluginOnlyCustomization`**

This Claude Code managed setting blocks skills, agents, hooks, and MCP servers from user and project sources, and it stops skills-directory plugins loading. `true` covers all four types. An array of `skills`, `agents`, `hooks`, and `mcp` values covers some:

```json
{ "strictPluginOnlyCustomization": ["skills", "hooks"] }
```

It doesn't restrict which plugins users install, and it doesn't reject the CLI flags that sideload plugins, agents, and MCP servers. Pair it with `strictKnownMarketplaces` and `disableSideloadFlags`.